To look at Claude API usage by the minute or by the hour, or to see the rate of 429 errors, open the Usage page of the Claude Console, which has shown those details since May 22, 2025. Cost information has its own place, the Cost page. Console users holding the Developer role were first allowed onto the Cost page on June 23, 2025; previously their access covered Usage and excluded Cost.